A developer running a security training chatbot set up the Claude API to retry declined requests on a backup model, yet some users still see a refusal. Her first plan is to append more models to the list.

The feature is server-side fallback (beta, header `server-side-fallback-2026-07-01`), and a longer `fallbacks` list won't help in six cases where no fallback runs:

- The fallback model is rate limited or overloaded.
- A workspace rate limit of 0 blocks the fallback model.
- The refusal's category is excluded.
- Default routing has no model for the category.
- A tool-use block is still open in a stream.
- A compaction summary was declined.

In each one, the response is the previous model's refusal, and no later entry in `fallbacks` is tried. Her chatbot needs its own handling for a refusal, and she should check the failing requests against these six causes.